Getting answers from Workday and taking action there, while staying in Claude instead of moving to another tool, is the purpose of a plugin in the Claude marketplace. Which capabilities are available is not fixed, because the listing ties them to each organization's entitlements and configuration. The plugin that brings Sana into Claude for this work is named Sana from Workday.